**Q: I interrupted the session, the workflow later ended, and now I'm waiting for the agent's summary. How long should I wait?**

**A:** Don't wait: after an interrupt, that turn might never come. Send a `user.message`, or read `result` from `workflow_run.status_ended` yourself. In Claude Managed Agents (beta), that event is always a workflow run's last `workflow_run.*` event, and normally the agent then gets a turn to read how the run ended. The turn comes later when the session is at its budget or the primary thread is waiting on your client, although with async tools the agent can read the outcome while a call waits. After an archive or termination, there is no such turn.